**The `capabilities` argument of `MCP::Server.new` (Ruby)**

`capabilities` is the argument of `MCP::Server.new` in the MCP Ruby SDK that tells clients what a Model Context Protocol (MCP) server offers. A server that provides only tools passes `capabilities: { tools: {} }` and lists nothing else. Setting it matters, because without it the gem also advertises prompts, resources and logging. The weather tutorial's server has two tools and nothing more, so it is created this way:

```ruby
server = MCP::Server.new(
  name: "weather",
  version: "1.0.0",
  tools: [GetAlerts, GetForecast],
  # The gem otherwise advertises prompts, resources and logging as well.
  capabilities: { tools: {} }
)
```